**Q: Block just used one Claude model for everything, right?**

It used more than one, picking by task. At the time of Anthropic's case study on Block, the company chose Claude 3.5 Sonnet for complex data analysis that required sophisticated reasoning. For requests that needed more steps and planning, it chose Claude 3.7 Sonnet. Block ran Claude on Databricks to power codename goose, its open source AI agent, and the capabilities it particularly valued in Claude were tool use and code generation.